**Wildcard bind of the MCP Inspector and `ALLOWED_ORIGINS`**

A wildcard bind, the all-interfaces binding used in containers, requires `DANGEROUSLY_BIND_ALL_INTERFACES=true` in the MCP Inspector. With that set, access over loopback works out of the box. Reaching the Inspector at any non-loopback address takes one more step: set `ALLOWED_ORIGINS`. That variable replaces the default list, so include the loopback forms that you still want:

```
DANGEROUSLY_BIND_ALL_INTERFACES=true
ALLOWED_ORIGINS=http://localhost:6274,http://127.0.0.1:6274,http://192.168.1.50:6274
```